**Work built before a model launch**

A demo or setup that was built ahead of a launch cannot go straight into Anthropic DevRel's claude-code-playground repository. It has to be run again on the public model first, and only then may it land there. The entry's README must also identify whichever publicly available model or models were used, calling them by their public names. Both requirements come from the "Model" line of `_template/README.md`, the entry template in anthropics/claude-code-playground.